Someone following a Claude Managed Agents session in a terminal wants two things on screen: what the agent says and which tool it is running. A Java client gets the tool label from `event.asAgentToolUse().name()` and the words from the text blocks in `event.asAgentMessage().content()`. In the Anthropic Java SDK's beta stream, those accessors sit behind the checks `isAgentToolUse()` and `isAgentMessage()`.

```java
for (var event : stream) { // SDK 3.3.0+
    if (event.isAgentToolUse()) {
        System.out.println("\nTool: " + event.asAgentToolUse().name());
    } else if (event.isAgentMessage()) {
        event.asAgentMessage().content().forEach(block -> block.text().ifPresent(textBlock -> System.out.print(textBlock.text())));
    }
}
```